Last year a hospital's cloud engineer told staff that nothing they typed about patients would reach the model's maker. A colleague now wants to change a per-model setting in Google Cloud, and the engineer wonders whether that statement will still be true.

The hospital uses Claude Desktop on third-party (3P), which routes inference through a provider the organization configures, here Google Cloud's Agent Platform. On that provider, the app normally sends no user data, prompts, or completions to Anthropic, so Anthropic does not interact with protected health information (PHI) that users upload.

Data sharing is the exception. When the organization turns on data sharing for a Claude model on Agent Platform, Anthropic gains access to users' prompts to that model and to the model's responses. Before approving the change, the engineer checks whether it is data sharing, and revises the statement for that model if so.